**Q: How do I see which tags successful Etsy listings have that mine is missing?**

Use `find-tag-gaps`, one of the six skills (named tasks) in Competitor Shop Tracker for Etsy, a plugin in the Claude marketplace. According to the plugin's listing, this skill finds tags that meet two conditions: top Etsy listings share them, and the seller's own listing does not use them. A tag that fits both conditions is the gap in the skill's name. The skill is meant for when a seller asks what tags competitors use, asks which tags are missing, or wants to compare tags with top listings.